In Anthropic's `k12-lesson-plan-creation` skill (repository anthropics/k12-teacher-skills), the grades 3–5 band for social studies allows background knowledge to come from either a short informational text at Lexile 600–850 or a teacher-led mini-lecture. It calls for accessible primary sources with some scaffolding, such as sentence-level glosses on hard vocabulary, and notes that photographs and short documents work well. Analysis questions are answered in writing. The lesson carries 5–6 vocabulary words, and students interact with them before reading the sources.